**`get_alerts` when a state has no alerts**

`get_alerts`, a tool in the Ruby version of the Model Context Protocol (MCP) weather server tutorial, treats the absence of alerts as an empty list and does not report an error. Its structured content is an empty `alerts` array, and its text names the uppercased state code held in `state_code`. In the Ruby MCP SDK code below, `format_alert` is the tutorial's helper that turns one alert into text.

```ruby
text = if alerts.empty?
  "No active alerts for #{state_code}."
else
  alerts.map { |alert| format_alert(alert) }.join("\n---\n")
end

MCP::Tool::Response.new(
  [{ type: "text", text: text }],
  structured_content: { alerts: alerts }
)
```